**Checking a company's metrics before building on them**

Before designing an analysis of Spotify with Claude, a user can ask which operational metrics the Daloopa integration holds for that company. The question matters because companies report different metrics and some historical data may be unavailable. Work that depends on a figure that doesn't exist, or that current integrations can't supply, can go off track. Asking first, company by company, is the fix for this common issue, known as a data availability challenge.